**Finance team questions about a sales-assisted Claude Enterprise plan**

*We paid for seats. How many tokens does each seat include?*

None. Seats on the usage-based Claude Enterprise plan come with no individual token allowance. Usage from the whole organization is billed together at API rates, regardless of who consumed it. If the organization has the US-only inference setting turned on, usage is billed at 1.1x standard API rates for Claude Opus 4.6, Claude Sonnet 4.6, and later models.

*Last month's $18,000 invoice offered a credit card option. This month's $52,000 invoice doesn't. Is the payment page broken?*

The page is working as designed. Sales-assisted invoices accept bank transfer (ACH or wire) or credit card, but invoices of $50,000 or more can only be paid by bank transfer. The card option doesn't appear at or above that amount.

*What about an invoice for exactly $50,000?*

It requires a bank transfer as well, because the threshold includes $50,000 itself.

*If we set a spend limit, what happens when it is reached?*

A spend limit is a maximum amount of spending for a user or for the organization. On sales-assisted plans it prevents usage from continuing past the threshold. Usage stays stopped until the next billing period begins or an owner raises the limit.

*Will we get any warning before that?*

Spend limit notifications serve this purpose. They send alerts when individual users or the organization as a whole approach the spending thresholds you configured.